**How many organization roles the beta Organization API defines**

Code that handles organization roles in the Claude API's beta Organization API has nine strings to account for. Two of them name ownership, `"owner"` and `"primary_owner"`, and two contain the word admin, `"admin"` and `"membership_admin"`. The remaining five are `"billing"`, `"claude_code_user"`, `"developer"`, `"managed"` and `"user"`. Together these nine strings make up the type called `BetaOrganizationRole`.